**Running a task with nothing checking its actions**

Complete trust in every action, connector, file, and app a task touches is the condition for letting Claude work with no approval pauses and no automatic review. In Claude Cowork that setting is "Skip all approvals," or Skip mode. "Needs approval" connector tools go through just as "Always allow" ones do. Two permissions still hold: "Blocked" tools are denied, and Claude is built to prompt before each use of an "Always ask" tool. A scheduled task might complete without using such a tool.